`MemorySyncInterval` in Go (Python: `memory_sync_interval`; TypeScript: `memorySyncIntervalMs`) is a minimum gap, not a schedule. `EnvironmentWorker`, the SDK worker for self-hosted Claude Managed Agents (beta), checks it after each call to a tool that runs in your sandbox and uses no timer. The default gap between two syncs of the attached memory stores is 15 seconds. A companion option, `MemorySyncDeletions` (Python: `memory_sync_deletions`; TypeScript: `memorySyncDeletions`), decides whether files that the agent deletes locally are deleted from the store too.